When the Chief of Staff agent from the Claude Agent SDK recipes in Anthropic's claude-cookbooks repository needs runway and burn figures, it can get them as JSON. Three fields report burn: `monthly_burn`, `quarterly_burn` and `burn_rate_daily`. Two more report runway: `runway_months` and `total_runway_dollars`. The agent's CLAUDE.md file lists these five fields as the output of the script `simple_calculation.py`, located at `./scripts/simple_calculation.py`.